A developer who wants one course that starts with basic API access and goes on to agents can find it at academy.claude.com. After accessing Claude, the outline moves to evaluating prompts, prompt engineering techniques, tool use, Retrieval Augmented Generation with agentic search, features of Claude, the Model Context Protocol, Anthropic apps (Claude Code and computer use), and agents and workflows, with a final assessment last. The Claude Academy course with that sequence is titled "Building with the Claude API".